**Why does my own input file appear among the session's outputs?**

*I figured listing files by session would return only what the agent produced. My uploaded CSV is in there too. Is this a bug?*

It's expected. For a Claude Managed Agents (beta) session, a Files API `files.list` call filtered by `scope_id` holds the files you mounted as inputs along with the ones the agent wrote to `/mnt/session/outputs/`. When collecting outputs, check the `downloadable` field and skip entries where it is false. In TypeScript:

```ts
for await (const f of client.beta.files.list({
  scope_id: session.id,
  betas: ["managed-agents-2026-04-01"],
})) {
  if (!f.downloadable) continue; // the list also holds the files you mounted
  const resp = await client.beta.files.download(f.id);
}
```